Two product lines at a real-estate listing software company call Claude in different ways: one through Claude Platform on AWS, the other through Claude Models on Google Cloud (Anthropic managed). The CTO assumes that extending Anthropic's safeguards program to brokerage customers would mean first moving everything to Claude Platform itself.

A move isn't needed. A company can offer Enterprise Frontier Safeguards (EFS) to its customers on both of those platforms as well as on Claude Platform. The setup is what changes. An approved company doesn't request access there. An admin accepts the terms in the Verification Portal, opened from the Claude Console's Grants or Programs page, and the company then asks its Anthropic account team for the remaining steps. Those steps begin only once the team confirms that the organization can offer EFS to its customers, so the CTO should plan time for that exchange.